**Looking up cases, notices and items across all workspaces**

Reading Safety Cases API data on Claude Models on Google Cloud (Anthropic managed) reaches every workspace in the organization, and those reads go to Data Access logs, which stay off until someone turns them on. Listing cases with `GET /v1/compliance/review/cases` takes `complianceReviewCases.list`, and opening one with `GET /v1/compliance/review/cases/{id}` takes `complianceReviewCases.get`. Notices at `GET /v1/compliance/review/notices` require `complianceReviewNotices.list`, while an item at `GET /v1/compliance/review/items/{id}` requires `complianceReviewItems.get`. Neither the User nor the Viewer role has any of the four, which leaves `roles/claude.admin` among the predefined roles.